# Worked example: a discarded response breaks an async tool conversation

An application uses async tools in the Claude Messages API. Its custom tool `render_video` answers first with a running result (`status: "running"`) and afterward sends progress updates, which are later results for the same call that are still running.

The history develops like this:

1. Claude calls `render_video`.
2. The application sends the first running result.
3. Claude's response is cut off by `max_tokens`, and the application leaves it out of `messages`.
4. The application sends another result for the call.

The request fails with the 400 error `each tool_use must have a single result`, since no response from Claude now separates steps 2 and 4. Omitting an empty response, or sending two progress updates in a row, has the same effect.

Here the older result is the call's first running result. If the step 4 result is final, it replaces both. If it is still running, the application removes it and delivers its output after Claude's next response.

Suppose instead that the gap falls later, between a progress update ("half rendered") and a result with `status: "completed"`. The two become one block holding both outputs, with `status: "completed"` taken from the newer. Had the older result been final, the newer would be dropped.

In the repaired conversation, suppose Claude's next response calls the wait tool. That call needs a result in the very next message, ahead of other content, as every call in a response does. Skipping it returns `` `tool_use` ids were found without `tool_result` blocks immediately after ``.